An occurrence is the form in which MCP Events, the Beta event extension of the Model Context Protocol, delivers each event to a client. It has five fields:

```
{eventId, name, timestamp, data, cursor}
```

The `cursor` marks a position in the event stream. After each delivery the client stores it, which is what lets the client resume later following a disconnect or a restart.